**What happens to my `contextManagement` settings when the Java tool runner compacts on demand? Are they sent along?**

They are not. For on-demand compaction (beta `compact-2026-09-04`, where your code asks Claude for a summary of the conversation), the Claude SDK tool runner assembles the request from its own parameters and omits context management. The Claude API doesn't accept `compaction` and `context_management` on the same request.

The field is `contextManagement` in Java and PHP, `ContextManagement` in C# and Go, and `context_management` elsewhere.

Omitting the field doesn't make every setup work, though. While it holds a compaction edit, the runner can't compact on demand, so `compactBeforeNextTurn()` isn't usable alongside it. Pick a single kind of compaction for each runner: either the edit in context management or the on-demand call.